**Planning memo: dependencies for getting risk detection alerts from self-hosted Claude Managed Agents**

**To:** platform lead
**Re:** who must do what before alerts can reach us

We want to hear about it when something risky happens in our agent sessions. Risk detection, on a self-hosted Claude Managed Agents server, provides that by email: one kind of message when a daily check finds new high-risk sessions, another when it pauses an agent. The messages leave through an SMTP server that we supply, so the work depends on people outside our team.

**Anthropic account team.** Self-hosted Claude Managed Agents needs access, and the account team is who we contact to request it.

**Mail team.** Their SMTP server must offer STARTTLS, with a certificate that our Managed Agents server trusts. If our internal certificate authority issued it, we add that authority to the server's trust and restart the server.

**Network team.** Our server must reach the SMTP server directly. The port is 587 unless we set another one.

**Our team.** Four stages, in this sequence:

1. Upgrade every server to a release that includes risk detection.
2. Set up email on the server. This is done once.
3. Send a test email to each recipient.
4. Turn on risk detection for our agents.

Email setup precedes activation, so the mail and network requests block stage 2 and everything after it. Stage 1 can proceed while those two requests are open.